**I found `https://code.claude.com/docs/en/zero-data-retention`. We use Claude Code with plain API keys. Is that page describing our setup?**

No, that Claude Code ZDR documentation applies to Claude Enterprise organizations only. It describes a zero data retention (ZDR) offering for Claude Code on Claude Enterprise, which is separate from legacy zero data retention (Legacy ZDR). That offering is open only to qualified accounts on Claude Enterprise, and Anthropic must enable it separately. Legacy ZDR does not cover Claude Code on Claude Enterprise at all. Your setup falls on the other side of the line: Legacy ZDR is the arrangement that applies to Claude Code used with API keys from a Commercial organization, meaning one under Anthropic's Commercial Terms of Service.